**`export_costs_to_csv`**

`export_costs_to_csv` is a Python example function in the Claude Cookbook that writes cost data from Anthropic's Usage & Cost Admin API to a CSV file. Its five columns are date, workspace_id, description, currency and amount_usd, with currency defaulting to "USD". The range ends at midnight UTC of the current day and starts `days_back` days earlier; `days_back` defaults to 30. `client` is the example's wrapper around the Admin API. The function begins like this:

```python
from datetime import datetime, time, timedelta

def export_costs_to_csv(client, output_file="cost_data.csv", days_back=30):
    end_time = datetime.combine(datetime.utcnow(), time.min)
    start_time = end_time - timedelta(days=days_back)
```